**Q: I'm a Python developer and figured Python must be the top language in Anthropic's numbers on coding usage. Is it?**

It is not. Anthropic's research on software development impact, as cited in the Claude Code ROI guide in the anthropics/claude-code-monitoring-guide repository, found that JavaScript/TypeScript dominated usage at 31% of queries. HTML/CSS followed at 28%. Python came third among the languages the guide cites, at 14% of queries, less than half the JavaScript/TypeScript share. These percentages come from Anthropic's research, and the guide links to it at https://www.anthropic.com/research/impact-software-development.